**The (+) menu in Claude's chat bar and in-depth analysis**

When a quick web lookup is not enough and a question needs fuller analysis, the place to go in Claude is the chat bar. Its (+) menu holds the option that switches on Research, the feature that produces a thorough, cited report. A job seeker who wants to study an industry or employer in depth, for example, would select Research from the (+) menu.